# Troubleshooting: the Claude Code status line percentage doesn't match the model's context window

**Symptom.** Your Claude Code status line script, which reads session JSON on stdin and prints a bar at the bottom of the interface, shows `context_window.used_percentage`. The number disagrees with what you get when you divide your tokens by the model's context window size, or it behaves differently after an upgrade.

**Cause.** In a local session, `used_percentage` expresses `total_input_tokens` as a percentage of your auto-compact window. It is measured against `context_window_size` only when auto-compact is off. Before Claude Code v2.1.336, `used_percentage` was a percentage of `context_window_size`, so a script written for an older version now shows a figure with a different denominator whenever auto-compact is on.

**Fix.** To follow usage against the model's full context window, do the division yourself with `total_input_tokens * 100 / context_window_size`:

```bash
#!/bin/bash
input=$(cat)
FULL=$(echo "$input" | jq -r '.context_window.total_input_tokens * 100 / .context_window.context_window_size' | cut -d. -f1)
echo "${FULL}% of full window"
```

With `total_input_tokens` at 15500 and `context_window_size` at 200000, the formula gives 7.75, and the script prints `7% of full window` because `cut` drops the decimals.

**Check the numerator too.** If you rebuild the figure from `current_usage`, include all three input categories. The field `total_input_tokens` adds `input_tokens`, `cache_creation_input_tokens` and `cache_read_input_tokens` together, so using `input_tokens` alone leaves out everything written to or read from the cache. Output is not part of that sum: it is reported in `total_output_tokens`, which holds the output tokens from the most recent response.